**Finding the list of MCP server statuses in Python**

To go through the MCP server statuses in a Python Agent SDK session, call `get_mcp_status()` on a `ClaudeSDKClient` and read the `mcpServers` key of the result. The key is camelCase, and the list under it holds `McpServerStatus` dicts. The wrapper that carries this list has the type name `McpStatusResponse`.

```python
# response is the McpStatusResponse from ClaudeSDKClient.get_mcp_status()
for server in response["mcpServers"]:
    print(server["name"], server["status"])
```